# Questions and answers: background and startup events in the TypeScript Agent SDK

**Which fields can a TypeScript Agent SDK app rely on when a background task ends?**
An `SDKTaskNotificationMessage` is the `system` message with subtype `task_notification`. It always includes `task_id`, `status`, `output_file`, `summary`, `uuid` and `session_id`.

**Which fields might be missing?**
Guard every read of `run_id`, `tool_use_id`, `reason`, `task_type`, `ambient`, `duration_ms`, `resource_links` and `usage`. If `usage` exists, it contains three numbers: `total_tokens`, `tool_uses` and `duration_ms`.

**Is the model told that a task notification is automated?**
Yes. Claude Code prepends a notice to the task notifications it passes to the model, and the notice says they're automated events.

**Is the notice the same for every notification?**
No. For the `scheduled-trigger` subkind, Claude Code uses another notice, one that also frames the delivery as an assigned task. An app can read the subkind from `origin.subkind` on the `SDKResultMessage`, after confirming `origin.kind === "task-notification"`.

**Must an app wait for startup hooks to finish before it hears about them?**
No. Claude Code writes `SDKHookStartedMessage`, `SDKHookProgressMessage` and `SDKHookResponseMessage` to the message stream right away, even when a `SessionStart` or `Setup` hook is still executing during session startup. Claude Code v2.1.169 through v2.1.203 were the exception and delivered them in one batch after such a hook completed.

**Why does a session created with `startup()` show no hook messages yet?**
In a session started with `startup()`, the hook started, progress and response messages reach the app once it calls `.query()` and iterates the result.